At a bike-rental company, Amara leads the mobile team. When the automated chat in their iOS app hands a rider over for support, she wants the app itself to receive the details of that handover.

The Zoom plugin's iOS virtual-agent examples, in Anthropic's knowledge-work-plugins repository, include a support handoff pattern for this. A Swift string named `handoffScript` holds JavaScript that listens for the `support_handoff` window event and forwards the event's `detail` to native code:

```swift
let handoffScript = """
window.addEventListener('support_handoff', (e) => {
  window.webkit.messageHandlers.support_handoff.postMessage(JSON.stringify(e.detail));
});
"""
```

The native message handler has the same name as the event, `support_handoff`. Only `e.detail` is sent, converted to a JSON string, and not the entire event. Amara's team injects this script and reads the JSON arriving on that handler.